A logistics company runs route-planning agents on self-hosted Claude Managed Agents on Kubernetes. Its engineer has enabled the server's side of the proxy that keeps secrets out of sandboxes, and now has to point the sandboxes at it.

That proxy is the egress gateway, `cma-egress`. Its sandbox side is configured in `cma-values.yaml`: set `egress.mode` to `gateway` and add a `gateway` block.

```yaml
egress:
  mode: gateway
  gateway:
    serviceIP: 34.118.224.53
    serverService: cma-server
    serverEgressService: cma-server-egress
    apiServerCIDRs:
      - 203.0.113.10/32
```

`serviceIP` is the free IPv4 address in the cluster's Service range that was chosen for the gateway. The two Service names come from `kubectl -n cma-server get svc`, and the values shown are those of a new install. `apiServerCIDRs` holds the cluster's API endpoint. Any other `egress` values already in the file stay as they are.